**My Claude Code mod calls `$.model.complete` with a cache breakpoint. `cache_creation_input_tokens` is filled on every call, but `cache_read_input_tokens` never is. Why?**

Constant writes with no reads have two explanations. Either the prefix, the start of the request up to your breakpoint, differs between calls, or the calls are further apart than the cache TTL.

Check the timing first. An entry lasts five minutes after its last use. That TTL comes from the user's Claude Code settings and not from the call, and setting `subagentPromptCacheTtl` to `1h` makes it one hour.

Then compare prefixes. `system` comes before `prompt`, so a call with a different `system` misses. Through Amazon Bedrock, Claude Platform on AWS, Google Cloud's Agent Platform, Microsoft Foundry or an LLM gateway, a breakpoint in `system` can miss when `prompt` starts differently, so put the static content at the start of `prompt`.